A one-to-one Slack DM with Claude runs on your own account, and an organization Owner can disable DMs for everyone. Channel work in Claude Tag is organized differently. Starting from the inside, a task such as "fix checkout latency" is in progress within its thread. That thread belongs to a channel, which holds memory, along with workspace notes that public channels share. Around the channels sits the container that sets Claude's identity and access, called the scope, and one-to-one DMs are not inside any scope.